To retrieve an organization's Claude Code usage for one particular day, such as September 8, 2025, write the day as a UTC date string in year-month-day order: `2025-09-08`. Each call to the Claude Code Analytics API reports on a single day, so a week of data takes seven separately dated requests. The date goes in `starting_at`, which every request to `/v1/organizations/usage_report/claude_code` must include; the endpoint requires no other parameter.